**Clearing thinking and the thinking display setting in the Ruby SDK**

Context management in the Anthropic Ruby SDK gained the ability to clear thinking in version 1.13.0, released 2025-10-29. The thinking display setting is a different feature, and it became generally available in version 1.24.0, released 2026-03-16. A further display mode named `updates` was added in beta by version 1.66.0 (2026-08-26).